A company that makes inventory-forecasting software pays for its Claude usage through a cloud marketplace. Sales now wants large retailers to pick up the AI costs themselves, and an engineer is asked whether work can begin this week.

The matching feature is Linked billing, in beta on the Claude API, which has customers pay through their own Claude organization. It sets a condition on the developer's side: the developer's organization must pay Anthropic directly for its API usage. Prepaid credits satisfy that, and invoiced billing does too.

An organization billed through a cloud marketplace can't bill customers this way, so the forecasting company's current arrangement rules it out. How the organization pays Anthropic is worth checking before any setup starts in the Claude Console.